`prefix_mismatch_behavior` is a setting to review before moving to Claude Fable 5.2 (`claude-fable-5-2`) or Claude Mythos 5.2 (`claude-mythos-5-2`). When it is left unset on these models, a request that fails the API's prefix check gets a 400 error, and this holds on every account. The behavior is a change from Claude Fable 5.1 that can break existing code. Before switching models, check whether your code changes `system`, `tools`, or earlier messages.